**One hard question in a long, cached chat with Claude**

Twenty turns into a Claude API conversation that relies on prompt caching, a user asks something that deserves deeper reasoning. Raising the top-level effort for that request looks natural, but it risks the cache, because that value is cached along with the prompt. The same goes for switching `thinking.type`. The feature made for this moment is per-message effort, which adjusts effort mid-conversation and preserves the cache. Leave `thinking.type` and the top-level effort as they were on the first turn.